**Giving MCP clients ready-made instructions**

A developer building an MCP server may want clients to avoid writing instructions for Claude from a blank page. If the instructions are written carefully once, on the server, a client can use them as a template and aim for better results than users would come up with on their own. The MCP server feature that holds these pre-built, high-quality instructions is called a prompt.